**Matching Claude API failures to C# exceptions**

A server error from the Claude API, meaning status 500 or higher, reaches C# code as `Anthropic5xxException`, and a network failure reaches it as `AnthropicIOException` (uppercase `IO`). For a 403 the class is `AnthropicForbiddenException`, and for a 401 it is `AnthropicUnauthorizedException`. The remaining 4xx statuses map as follows: 400 to `AnthropicBadRequestException`, 404 to `AnthropicNotFoundException`, 422 to `AnthropicUnprocessableEntityException` and 429 to `AnthropicRateLimitException`. A final, general `catch` clause names the base class `AnthropicApiException`.